**A teammate says we must have negotiated special limits, because our Claude Platform on AWS badge reads "Custom tier". Nobody remembers negotiating anything. Is he right?**

The badge doesn't prove that. On the **Rate limits** page of the Claude Console, every organization on Claude Platform on AWS sees **Custom tier**, regardless of the usage tier it is really on. A brand-new organization that was just placed on the Start tier shows the same label as one that has moved higher.

So the label can't tell you your tier, and it won't change when your tier does. Look at the rate limits listed on that page to see what applies to your organization.